**Code Review: Capturing a Plan from Claude Agent SDK Plan Mode**

Plan mode in the Claude Agent SDK makes an agent produce an execution plan without carrying it out. The Python change under review captures that plan so it can be written to a persistent markdown file, which stakeholders read before they approve execution.

Submitted code:

```python
import re

def get_plan(text):
    match = re.search(r"<plan>(.*?)</plan>", text, re.DOTALL)
    return match.group(1)
```

**Comment 1: the pattern is fine.** It is the expression that the Claude Cookbook's chief of staff agent uses to pull content from between `<plan>` tags.

**Comment 2: handle missing and empty results.** This version fails when `text` is `None` or holds no tags, and it accepts an empty pair of tags as a plan. The cookbook's helper accepts a match only if it is longer than a minimum length, 200 characters by default:

```python
def extract_plan_from_xml(text: str | None, min_length: int = 200) -> str | None:
    if not text:
        return None
    match = re.search(r"<plan>(.*?)</plan>", text, re.DOTALL)
    if match:
        extracted = match.group(1).strip()
        if len(extracted) > min_length:
            return extracted
    return None
```

**Comment 3: message text is only one place to look.** An agent in plan mode may deliver its plan as direct text, through the Write tool, or in Claude's internal plan directory. A capture routine that reads a single one of these can come back empty although a plan exists. Please run the extraction against all three, so that reviewers get a file whichever route the agent took.

**Verdict:** changes requested.